**New to this. Do I need some special header to use self-hosted sandboxes with Claude, and is it one just for sandboxes?**

You need one beta header, `managed-agents-2026-04-01`. It is the Managed Agents beta header, and it is the only one required for self-hosted sandboxes.

Beta headers give access to experimental features and new model capabilities before they become part of the standard API. Self-hosted sandboxes in Claude Managed Agents, which move an agent's tool execution into infrastructure you control, are such a feature. They are in beta on every model across the Claude API, Claude Platform on AWS, and Claude Models on Google Cloud (Anthropic managed).